A leasing coordinator runs the same sublease through his Python script twice and gets two differently organized summaries. He cannot line them up or tell whether a clause was skipped. The script calls `claude-sonnet-5-5` on the Claude API with a prompt that begins "Summarize the following text in bullet points. Focus on the main ideas and key details:".

The Claude Cookbook guide "Summarization with Claude" describes this limitation: a basic prompt gives no standard, formalized output across reruns. With little structure to parse, the summaries are harder to read, harder to trust because omissions are difficult to detect, and trickier to use in a real-world context.

The guide's first remedy is to adjust the prompt. It appends 3 examples of summarized documents, a technique called few-shot or multi-shot learning, and tells Claude "do not preamble". The examples show Claude what kind of summary is wanted.